**Q: My helper's parameter is typed `BetaMessageParam["content"]`, and since upgrading the Claude TypeScript SDK it admits `undefined`. What should I use?**

Use `BetaMessageContentParam` when you mean the content of a user or assistant message. In `@anthropic-ai/sdk` v1 (API version `2026-10-21`), `BetaMessageParam` is a union with one type per role, and the beta system type's `content` is optional. That puts `undefined` into `BetaMessageParam["content"]`.

Value checks need the same care. Ruling out a string no longer proves that you have an array, so test for the array itself:

```typescript
// Before
const types =
  typeof message.content === "string" ? [] : message.content.map((block) => block.type);

// After
const types = Array.isArray(message.content) ? message.content.map((block) => block.type) : [];
```